Troubleshooting delivery and engagement issues is one job that an AI agent can take on in OneSignal's customer engagement platform. Answering questions about products and campaigns is another, and generating insights is a third. All three appear as agent abilities in a Claude marketplace listing, and the connector credited with enabling them is the OneSignal MCP server, which gives agents access to the platform over the Model Context Protocol (MCP).